`prefix_mismatch_behavior`, found at `thinking.block_binding.prefix_mismatch_behavior`, offers a way past thinking blocks that were invalidated by editing or removing the Claude API's advisor tool (beta), the tool that lets an executor model consult an advisor model. With the value `"drop_block"`, the API drops those thinking blocks and the conversation can continue. Set it on the request that contains the edit and on every later request in the conversation. The setting is in beta and needs the `thinking-binding-controls-2026-08-01` beta header.